World Wide Technology (WWT) builds technology infrastructure for Fortune 100 companies, hyperscalers and major telecom carriers, and much of it is configured in WWT's integration centers before it ships. According to Anthropic's case study on the company, WWT also runs as its own "customer zero" for Claude. This means that it proves each use of Claude on its own business first and then brings that experience to the organizations it serves.